**Why a session join misses agent-owned remote sessions**

A join that compares each group member's `user_id` only with `user.id` finds local sessions and user-owned remote sessions in the Claude Compliance API, but it overlooks remote sessions owned by an agent. On those objects the human's ID is stored in a different place, and only when one is recorded, so some agent-owned sessions have no human ID to match against. To catch the ones that do, add a second comparison against `started_by_user.id`.